An administrator may want every Claude Code user limited to one plugin marketplace and also want that marketplace registered for them in advance. One `managed-settings.json` handles both:

```json
{
  "strictKnownMarketplaces": [
    { "source": "github", "repo": "acme-corp/plugins" }
  ],
  "extraKnownMarketplaces": {
    "acme-tools": {
      "source": { "source": "github", "repo": "acme-corp/plugins" }
    }
  }
}
```

The restriction comes from the source object listed directly in `strictKnownMarketplaces`. The pre-registration comes from the named entry, `acme-tools`, which wraps the same object in a nested `source` field under `extraKnownMarketplaces`.